**Proposed diffs in the Claude Code VS Code extension (2.1.331)**

Proposed diffs behave differently in the VS Code extension from Claude Code 2.1.331. Saving one accepts it only after the user has clicked or typed in its proposed side, which is the right side. A notification appears when a save is refused, or when closing with Save applies nothing. Diffs that come from a terminal session open without moving keyboard focus, and beside a file with unsaved changes; the user answers them by clicking Accept or by using the terminal.